UNKNOWN is the status that the gap inventory prompt in Anthropic's Claude Code Migration Kit gives to a row that stays disputed. When one of the skeptic reviewers, the agents that attack proposed translation answers, refutes an entry with evidence, Claude revises the entry once and resubmits it. If it is still contested after that, no guess is allowed. The row goes into the table as UNKNOWN, together with the question the human needs to answer.